**No need to choose between examples and code execution access**

Can a tool that code execution calls also ship with a sample input? It can, in a single definition. A Go program for the Claude API fills in name, description and schema as usual, then sets both `AllowedCallers` and `InputExamples` on the same `anthropic.ToolParam`, keeping the code execution tool next to it.

```go
Tools: []anthropic.ToolUnionParam{
    {OfCodeExecutionTool20260120: &anthropic.CodeExecutionTool20260120Param{}},
    {OfTool: &anthropic.ToolParam{
        Name:        "lookup_order",
        Description: anthropic.String("Look up an order by id. Returns it as JSON."),
        InputSchema: anthropic.ToolInputSchemaParam{
            Properties: map[string]any{"order_id": map[string]any{"type": "string"}},
            Required:   []string{"order_id"},
        },
        AllowedCallers: []string{"code_execution_20260120"},
        InputExamples:  []map[string]any{{"order_id": "A-1001"}},
    }},
},
```